Slint AI Plugins, a Claude marketplace plugin for Slint GUI applications, carries the Verified developer tier. In the marketplace's wording, "Verified plugins come from developers whose identity Anthropic has verified." The tier is therefore a statement about the identity of the developer behind the plugin. Its listing also places the plugin in two categories, Engineering and Code.